"Can we skip the restart?" asks a developer at a ferry operator. The timetable agent's link to a crew-roster tool has been removed, the authorization server now refuses the agent, and bouncing the servers looks like needless disruption.

The restart cannot be skipped. Self-hosted Claude Managed Agents servers hold the OAuth tokens that sessions obtained through workload authorization grants, the beta feature in which the server trades a signed agent-identifying JWT for a token. Until every server has restarted, a held token works again if the MCP server's entry comes back on the agent. Restarting some servers and not others leaves that opening.

One step remains after the restart: any other vault credential for the crew-roster MCP server is revoked at the place where it was issued. Throughout, the `wag` credential and its vault are left in place, since removing them makes running sessions call with another credential or none.